Tomás has just joined a logistics company as a director and is still learning who works where. His company keeps its performance information in Lattice, and he wants to know whether the connection to Claude has anything for people and company structure, or only for evaluations.

It does have such tools. Among the 20 tools on the Claude marketplace listing for the Lattice plugin, five carry names about people and the organization:

- `whoami`
- `find-employees`
- `find-reports`
- `find-ancestors`
- `list-departments`

The listing presents these as names without individual descriptions. They sit alongside tools for reviews, updates, feedback, goals, grow competencies and one-on-ones. What Tomás can see through them is covered by a general statement in the listing: Lattice MCP, the plugin's connection into Claude, brings in Lattice data "grounded in the same permissions customers already trust."